**How long to keep trying a dead endpoint**

Amara operates an MCP server for a ticketing product. One customer's callback URL went down, and her retry queue kept growing because she had set no limit. The Model Context Protocol Events Extension (SEP-3415, created 2026-10-05, status Final) says that webhook retries are bounded. Servers SHOULD cap both the number of attempts and the elapsed retry window, and SHOULD NOT retry indefinitely. The example given is 3 to 5 attempts spread over no more than 10 to 15 minutes.

If the server has suspended delivery for a subscription after repeated failures, that time pauses the window and does not use it up.

When an event runs out of retries, Amara's server counts it as abandoned for the purposes of the `cursor` watermark, the resume position that clients save. Where the upstream system is durable, the event can still be recovered by cursor replay.